**CloudTrail Data events and Management events for Claude Platform on AWS**

Data events and Management events are the two classes that CloudTrail assigns to IAM actions on Claude Platform on AWS. A Data event is a high-volume, data-plane operation, and a Management event is a control-plane operation. The Data class includes inference, batch, model, file, skill, user profile, and usage and cost actions. It also includes the Claude Managed Agents actions, apart from vault and webhook actions.